One attestation event might arrive with no `review_date` key, and another might contain `"review_date": null`. A consumer of Anthropic's Compliance API should treat those two cases alike. If an event carries an `action` string outside the documented list, or an unfamiliar `control` identifier, the consumer forwards that value unchanged, and it does so for undocumented values of other fields too. Extra fields that it was not written to handle are ignored. These rules apply to the Security posture activities that the Activity Feed records.